After Claude answers an opening question, a Rust program keeps the dialogue going by appending that answer and a new user turn to the same parameters, then sending them again. The parameters are passed by reference on each call:

```rust
let reply = client.messages().create(&params).await?;
let params = params
    .add_message(reply)
    .add_message(MessageParam::user("Can you give an example?"));
let reply = client.messages().create(&params).await?;
```

The order is send, extend, send. In the beta Anthropic Rust SDK for the Claude API, the extending step is the `add_message` method on the request parameters.